**Sounding sure versus being reliable**

How certain an AI model says it is and how dependable its answer turns out to be are two separate things, and the link between them is loose. The mismatch has a source in training: fine-tuning, the stage that adds assistant behavior, draws on people's judgments of what makes a response good, and those judgments leave marks. In the lesson "How AI Gets Its Character," Claude Academy calls this particular mark loose confidence calibration.